**Q: I thought only our own employees could talk to our Claude. Can the client's staff in a shared Slack channel really use it?**

They can, once Claude Tag is on in that Slack Connect channel (a channel your workspace shares with another company). People from the other company can mention `@Claude` or reply in a thread Claude is part of, and Claude answers them. Its replies aren't private to your side: everyone in the channel, including the other company's people, can read what Claude posts.

Claude is on there only when **How should Claude work in channels with guests** is **Channel only** or **Full access**; the default, **Restrict**, keeps it silent. On the Enterprise plan, the **Restrict to roles with Claude Tag access** toggle limits who can use it.